**Brand new to this plugin. We haven't got any guidelines set up yet. What happens if I run enforce-voice anyway?**

Claude will ask you to supply them. The `/brand-voice:enforce-voice` command in Tribe AI's Brand Voice plugin for Claude Cowork first looks for guidelines generated earlier in the conversation, then for a saved file in your working folder. If neither place has any, the command has Claude ask you to do one of three things: run `/brand-voice:discover-brand`, run `/brand-voice:generate-guidelines`, or paste your guidelines directly into the conversation. The discovery command is the plugin's tool for searching scattered brand materials, such as style guides, pitch decks and transcripts. The writing steps begin once guidelines are loaded.